Yuki's company has linked GitHub, and she now wants Claude to use only the design-system repository in the front-end team's Slack channel. She holds the **Claude Tag Admin** permission; the **Owner** role also allows this. The GitHub page in Claude Tag admin settings assigns repositories place by place:

1. Go to **Organization settings > Claude Tag**. Under **Claude's access**, select the **Claude's connectors** tab and open **GitHub**.
2. Under **Assign access**, find the channel's row. The **Slack** row covers every workspace and channel. For an unlisted place, click **Add place**, choose it under **Where**, and click **Add**.
3. In the **Access** column, click **Select access**, or the repositories already picked, and select the repository. A bundle holding repositories can be chosen under **Bundles** in the same picker.
4. Click **Save changes**.